**Q: I recall that the debugging prompt example in Anthropic's guide "Scaling agentic coding across your organization" gives Claude Code more than the server stack trace. Is that correct?**

That's correct. The guide's content-rich prompt example, about 500 errors on login, supplies errors from every layer of its sample app. From the server comes the full stack trace, headed "Error: Authentication failed during login process". The logs contribute the database connection errors:

```
[2024-01-15 14:23:15] ERROR: connection to server at "localhost" (127.0.0.1), port 5432 failed: FATAL:  password authentication failed for user "myapp_user"
[2024-01-15 14:23:15] ERROR: Query execution failed - relation "users" does not exist
```

The browser console error is included as well, and it begins with this line:

```
POST http://localhost:3000/api/auth/login 500 (Internal Server Error)
```